An organization that already retrieves Claude chat data for compliance purposes sees no change to that data after the extension Anthropic announced on August 11, 2026. The session endpoints introduced then are additive: they sit beside what existed before. Through them, compliance and security teams can pull content and metadata from Claude Cowork and Claude Code sessions, using the interface they already know from chats, which is Claude's Compliance API.